**Effort level after automatic model fallback**

After automatic model fallback, which moves a safety-flagged request to another model, Claude Code keeps the effort level that the flagged request ran at. A session on Opus 5.5 at its default `medium` that falls back to Opus 4.8 stays at `medium`, although Opus 4.8 defaults to `high`. The level no longer carries over once the user chooses an effort level, picks a model in `/model`, or resumes the session later. Effort set for a single turn, such as with `ultrathink`, applies to that turn only.